Three configuration patterns appeared consistently in the successful large-codebase deployments of Claude Code that Anthropic observed, as reported in its May 14, 2026 article. The first is making the codebase navigable at scale. The second is actively maintaining CLAUDE.md files, the context files Claude reads automatically, as model intelligence evolves. The third is assigning ownership for Claude Code management and adoption. Anthropic adds that the way a team configures Claude Code still depends heavily on how its particular codebase is structured.